**How do I get rid of an environment I no longer need in the Claude API?**

I created a few environments while testing and want to clean them up. Which call removes one?

**Answer:** Use the Delete Environment endpoint, which is part of the Claude API beta. Send an HTTP `DELETE` request to `/v1/environments/{environment_id}`, putting the ID of the environment you want removed in the path. When the call succeeds, the API replies with a confirmation of the deletion.

```bash
curl https://api.anthropic.com/v1/environments/$ENVIRONMENT_ID \
    -X DELETE \
    -H 'anthropic-version: 2026-10-21' \
    -H 'anthropic-beta: managed-agents-2026-04-01' \
    -H "Authorization: Bearer $ANTHROPIC_API_KEY"
```

The path holds a single ID, so for several leftover environments you repeat the request with each ID in turn.